**Comparison: tools that change things and tools that look things up in the Render connector**

The Render connector in the Claude marketplace, added with the listing's "Add to Claude" option, is Render's official MCP server. It lets AI apps and agents create, deploy and manage Render cloud infrastructure through natural language by calling named tools. Going by their names, many of those tools divide into ones that create or update something and ones that get or list something.

| Area | Create or update | Get or list |
|---|---|---|
| Web services, static sites, cron jobs | `create_web_service`, `create_static_site`, `create_cron_job`, `update_static_site`, `update_cron_job` | `list_services`, `get_service` |
| Render Postgres | `create_postgres` | `get_postgres`, `list_postgres_instances` |
| Key Value | `create_key_value` | `get_key_value`, `list_key_value` |
| Environment variables | `update_environment_variables` | |
| Logs and metrics | | `list_logs`, `list_log_label_values`, `get_metrics` |

The first row reflects the server's ability to create and deploy web services, static sites and cron jobs. The next two rows cover the data stores it can provision, which are Render Postgres and Key Value instances.

Configuration sits on the changing side. Besides environment variables, the server can update compute plans for Render infrastructure.

Observation sits on the other side. Streaming logs and analyzing performance metrics are both among the server's abilities, and the three tools in the last row serve them. A request such as "Show me the logs for my static site" belongs in the right-hand column, while "Set up a new cron job" belongs in the left.